`xhigh` is the effort level recommended as the starting point for coding and agentic work on Claude Opus 4.7. Effort, set through `output_config.effort` in the Messages API, governs how many tokens the model spends on a response. The `xhigh` level also suits exploratory tasks, such as repeated tool calling, detailed web search and knowledge-base search. Token usage is meaningfully higher than at `high`.

```python
output_config={"effort": "xhigh"}
```